**How to run the supplier escape chain with missing inputs**

The `supplier-escape-to-alternate-source` skill of the Claude for Manufacturing plugin builds a request for quote (RFQ) for an alternate supplier after a vendor causes a defect. It requires no connector and defines what Claude does when an input is absent.

1. **Establish where demand and vendors come from.** With no ERP available (NetSuite or Infor M3), the demand picture and vendor list are drawn from documents, or Claude asks for them. The package states which route was used.

2. **Check export freshness before naming a volume.** Claude is told to verify how current the usage and demand exports are before any volume goes to a supplier, and to give the window behind each figure. A stale export understates demand, and a supplier that prices against the wrong annual volume sends back a bid nobody can use.

3. **Handle a missing clause set.** If the standard quality clause set is unavailable, Claude lists the clauses found on the current part record and marks the set **unverified**.

4. **Handle a part with no drawing.** A commodity or catalog item may have none. The request then becomes specification-based, and the chain does not block.

5. **Report an unsearchable history.** Without the quality document library, the recurrence check says "no searchable history available" instead of saying nothing.

6. **Read the results in the reply.** Every document the skill produces appears there in full, along with every delimited block and outbound check. Ask for a Word or Excel copy as well if one is useful. The skill rules out `.txt`, and it rules out a file delivered in place of the reply, because nobody has seen or checked a document that lives only on disk.